**Q: How do I control how long Cowork tasks stick around on our staff computers? We're set up under the HIPAA configuration.**

Set `cleanupPeriodDays` in Claude Code's managed settings. Its value is the number of days your records policy lets a computer keep Cowork (local mode) tasks, meaning Cowork sessions that run locally in Claude Desktop. The value must be a whole number of 1 or more, so 0 and fractions are not valid.

When no managed value exists, Claude Desktop uses the value in the member's own `~/.claude/settings.json`, or 30 days. If your Claude Enterprise organization also uses server-managed settings, an Owner should set `cleanupPeriodDays` there as well. With the HIPAA configuration applied, Claude Desktop deletes tasks that have been inactive for longer than this period.